**Q: I found both `disableWorkflows` and `enableWorkflows` in Claude Code. Aren't they the same switch written two ways? I only want to change things for me.**

They serve different purposes, although both concern dynamic workflows. `disableWorkflows` turns dynamic workflows off for everyone. `enableWorkflows` turns them on or off against your plan's default, and it's the one to use for yourself. Despite its name, it can switch workflows off as well as on.

Since you only want to change your own setup, pick `enableWorkflows`. Both keys have the scope `Any file`, so each can go in `~/.claude/settings.json`, `.claude/settings.json`, `.claude/settings.local.json`, or your organization's managed settings.